**I'd guess the bigger Claude models all default to `high` effort, Opus included. True?**

Not for Opus. In the current lineup, Claude Fable 5.2 is the only model whose effort parameter defaults to `high` on the Claude API. Claude Opus 5.6, Claude Sonnet 5.6, and Claude Haiku 5.5 all default to `medium`.

Thinking splits the lineup differently. All four use adaptive thinking, in which the model decides how much to think and effort steers it. It is always on for Claude Fable 5.2, Claude Opus 5.6, and Claude Sonnet 5.6. Claude Haiku 5.5 is listed as adaptive without the always-on label, and so is the legacy Claude Sonnet 5.